**Q: I heard the Anthropic SDK for Ruby is largely machine-generated, but that hand edits still survive regeneration. Is that accurate?**

Yes, with one caveat. According to CONTRIBUTING.md in anthropics/anthropic-sdk-ruby, most of the SDK is generated code, and modifications you make are persisted between generations. The catch is that a manual patch may end up in a merge conflict with changes coming from the generator.

Two directories are exempt from the generator's changes: it will never modify the contents of `lib/anthropic/helpers/` or `examples/`. Anything placed in those two locations is left alone when the rest of the library is regenerated.